A newly hired staffer in a data protection officer's office skipped several setup questions while hunting for files and can't remember which. The privacy-legal plugin (anthropics/claude-for-legal) has a checkpoint for this. Before writing the practice profile, the configuration that the plugin's other skills read, the cold-start-interview skill tells Claude to list questions that were skipped or answered with placeholders. It gives particular attention to data processing agreement (DPA) positions and the three seed documents: privacy policy, DPA template and reference privacy impact assessment (PIA). Claude is to ask whether to fill them now or leave them as placeholders, then wait.

The skill forbids silent gaps: every `[PLACEHOLDER]` should be a deliberate choice to skip, not a question that scrolled past. If the DPA template or reference PIA was skipped, the profile gets the note `[POSITIONS UNTESTED]` so downstream skills know.